**Getting a first page of Artifacts from the command line**

Someone who has a Compliance API key stored in `ANTHROPIC_COMPLIANCE_API_KEY` and wants a page of the Artifacts owned under their parent organization can run this single line:

```bash
curl https://api.anthropic.com/v1/compliance/apps/code/artifacts -H 'anthropic-version: 2026-10-21' -H "Authorization: Bearer $ANTHROPIC_COMPLIANCE_API_KEY"
```

No filters are attached, so the results are not narrowed by organization, owner or update time, and the default maximum of 20 results applies. The request goes to `GET /v1/compliance/apps/code/artifacts`, which Anthropic's Claude Compliance API calls List Code Artifacts.